**Two Bundles disagree about a repository: which access wins?**

Write access wins. When one of a Claude Tag session's Bundles lists `acme/api` as read-only and another grants write access, the session can write to it. To cut off writes, check all of the session's Bundles, including those that Claude Tag manages, like the Slack channel's own Bundle. Content that a running session has already copied from the repository stays with that session. Keep both points in mind when removing a repository through Update Bundle Repositories in the Claude Tag API (beta, Claude Enterprise organizations only).